Bearer tokens, long hex strings, home-directory names and mnemonic phrases are stripped from a conversation excerpt before it is attached to feedback about the TRES Finance plugin for Claude Code. Anything that looks like a BIP-39 mnemonic phrase of 12–24 dictionary words is deleted outright. Paths under `/home/<name>/` or `/Users/<name>/` become `/Users/[REDACTED]/`, a standalone 64-character hex string becomes `[REDACTED_HEX]`, and text matching `Bearer [A-Za-z0-9._\-]{20,}` becomes `Bearer [REDACTED]`. Claude is told to run this pass on each message by the `tres-request-skill-update` skill.